# Design note: a job that saves copies of flagged messages

**Purpose.** The job retrieves messages that Anthropic flagged for our organization through `GET /v1/compliance/review/items/{item_id}`, a beta Compliance API endpoint of the Claude API, and stores a copy of each.

**Input.** Each task carries one `item_id`. For a message this is the `msg_...` ID, taken either from what the client received or from the review case that lists it.

**Timing.** Every item has a `content_expires_at` date-time, by which it should be read and any needed copy saved. An item can stop being readable earlier, so the job saves on first read and doesn't schedule work for the deadline.

**What a copy contains.** For `details` of type `message`, we keep `message_id`, `model` (the model the call named, null if none was recorded) and `content`. Content of type `create_message` has the `POST /v1/messages` request body and the model's `Message`, with thinking blocks and unpublished fields removed from both. When a user's message came from an Anthropic app such as Claude Code, `system` is a placeholder. A null `response` means none was stored, as when the client disconnected.

**When there is nothing to copy.** A null `content` comes with a `content_unavailable_reason`. We record `not_captured` (the message was never stored) separately from `stored_copy_unavailable` (it was stored and can't be returned).

**Refused access.** A 400 whose `error.details.error_code` is `cmek_key_disabled`, `storage_bucket_unreadable` or `customer_storage_refusal_unattributed` means access to our encryption key or storage bucket was refused. The job logs the code and marks the task as not yet saved.